# Pairing session: planning tools for a travel-booking agent

Two developers are deciding how a Claude API agent will gain and lose tools under the beta `inline-tools-2026-09-15`, where a tool change is an appended `role: "system"` message.

**Ines:** The agent only needs browser use once the customer picks a flight. I planned to define it by value at that point, with the full definition in a `tool_addition` block.

**Tomas:** The beta won't allow that. While it lasts, browser use and computer use can't be defined in a message. You declare them in `tools` and add them by reference, which means naming a tool that is already declared.

**Ines:** Our seat-map tool is an ordinary custom tool, so that one could go by value.

**Tomas:** It could, but we know about it before the first request. A tool like that belongs in `tools` with `defer_loading: true`, and we show it by reference later. By value suits a tool we only learn about along the way. Such a tool can be deferred too, if `defer_loading: true` goes inside its `definition`.

**Ines:** After booking, I want the seat-map tool out. Do I drop it from `tools`?

**Tomas:** Leave the array as it was. Append a system message with a `tool_removal` block that names the tool by reference.

**Ines:** Suppose we had defined a tool in a message, and its dated `type` required a beta header. Can that header go once the tool is removed?

**Tomas:** It has to stay. Removing or replacing a tool doesn't take its definition out of the history, so every later request in that conversation still sends the header.